**Which Anthropic C# SDK version added `claude-opus-5-6` and `claude-sonnet-5-6`**

A C# developer looking for the SDK release that introduced the `claude-opus-5-6` and `claude-sonnet-5-6` models, or thinking titles (beta), will find them in Anthropic C# SDK 13.24.0, dated 2026-12-21. Handling `schema_enforcement_failed` involves two versions. As a stop reason it came with 13.24.0, but as one of the beta `stop_details` types it first appeared on 2026-12-22, in 13.25.0.